## Myths and facts: memory stores in your own sandbox

Moving Claude Managed Agents tool execution to a self-hosted environment invites some wrong assumptions about memory stores, the memory files a session attaches through `resources`. The corrections below describe `EnvironmentWorker` in the Python, TypeScript and Go SDKs.

**Myth: "Self-hosting makes my disk the master copy."**
The files in the sandbox are a downloaded copy that the worker keeps in sync. The authoritative store stays with Anthropic. For that reason version history, redaction, and Console viewing and editing behave as they do for cloud sessions.

**Myth: "It's my machine, so I can mount the store wherever I like."**
The mount path isn't settable. The worker derives it from the store's name and places it under `/mnt/memory/`, matching the cloud path. A store called "User Preferences" appears at `/mnt/memory/user-preferences/`.

**Myth: "I must explain the path to the agent."**
The session's system prompt already describes where the store is.

**Myth: "The agent needs a special memory tool."**
It uses `read`, `write`, `edit`, `glob` and `grep`, the same file tools it uses elsewhere. The worker makes this possible by adding the store directories to `allowed_roots`.

**Myth: "A local copy means read-only access is ignored."**
Stores attached with `access: "read_only"` are added to the file tools' `read_only_roots`.

**Myth: "Memory activity in my sandbox is invisible from outside."**
Every memory read and write by the agent appears in the session's event stream as an ordinary tool event.

One real limit remains: this feature isn't offered on Claude Platform on AWS or on Claude Models on Google Cloud (Anthropic managed).